Code that already builds Claude API request bodies and parses standard server-sent events (SSE) has the two formats that Claude in Amazon Bedrock uses, because the body shape matches and streaming is standard SSE. The address is specific to Bedrock. For a workload in `us-east-1`, the host is `bedrock-mantle.us-east-1.api.aws` and the path is `/anthropic/v1/messages`. Other regions fill the placeholder in the general form, `https://bedrock-mantle.{region}.api.aws/anthropic/v1/messages`. This endpoint is called `bedrock-mantle`.